Two reports land on a nonprofit fundraiser's desk for the same donation page, and the totals do not match. One comes from GA4 and the other from Microsoft Clarity, and she is tempted to merge them into a single table. Automations.app's Microsoft Clarity Skills plugin in the Claude marketplace includes a skill for setting such figures side by side: clarity-ga4-comparison.

Per the listing, the skill compares separate sanitized GA4 and Clarity aggregates without conflating sessions, attribution, coverage or conversion metrics. The wording describes the input: two separate sets of aggregate figures, both sanitized. It also names four areas in which the comparison avoids treating unlike figures as the same. For the fundraiser, the result is a comparison of the two reports in which sessions, attribution, coverage and conversion metrics are not blended together.